If the Claude Managed Agent in the Claude Cookbook's MongoDB Atlas fraud-review recipe asks for similar cases without giving `k`, the search uses 5 precedents. A `record_decision` call that leaves out optional fields is handled in a similar way: confidence 0, an empty list of risk factors, and a case treated as not escalated. These fallbacks are applied in the application's own Python process by the handlers `_hybrid` and `_record`, which read the tool input dict with `inp.get(...)` and a default as the second argument:

```python
confidence=inp.get("confidence", 0),
risk_factors=inp.get("risk_factors", []),
escalated=inp.get("escalated", False),
```